**Owner access**, a row on the **Admin permissions** tab of a custom role in claude.ai, is the only custom role permission that lets a member turn the Security posture page off and on. Otherwise that power is limited to the **Owner** and **Primary owner** roles. Using it has an effect beyond the page: from the moment the page is turned off until it is turned on again, the Compliance API's Security posture endpoint returns 404 for the organization.